**Hash and array requests during the 2026-10-21 SDK upgrade**

While deleting references to single-member enums for Claude API version `2026-10-21`, leave plain data structures as they are. A Ruby hash or a PHP array sent to Claude Managed Agents (beta) needs no edit, and its type label is still required, including on nested items. In PHP that label is the `'type'` key. In Ruby SDK v2 it is `type:`, which appears on both the event and its text block when a message is sent to a session:

```ruby
client.beta.sessions.events.send_(
  session.id,
  events: [{type: "user.message", content: [{type: "text", text: "Hello Claude!"}]}]
)
```